Scholarship payouts at a small foundation go through a function that a Claude Managed Agents (beta) agent can call. The developer had wrapped it in a home-made yes/no prompt, and her lockfile holds an `anthropic` release older than 2.19.0.

What fits is a permission policy on the custom tool. Version 2.19.0 of the `anthropic` Python SDK was the first version with permission policies on custom tools, so the dependency has to be raised first:

```bash
pip install "anthropic>=2.19.0"
```

The client then handles each `agent.custom_tool_use` event by its `evaluated_permission`. On `allow` it runs the tool and sends a `user.custom_tool_result`. On `ask` it gets a person's decision, sends a `user.tool_confirmation` with `allow` or `deny`, and runs the tool only when approved. On deny it does nothing, because the server answers the call itself. The async reference custom tool loop additionally needs Python 3.11 or later.